The `profile` argument of a `provider "anthropic"` block names the credential profile that Anthropic's beta Terraform provider uses on the Claude API. It also protects against an environment override. Without it, an exported `ANTHROPIC_API_KEY` or `ANTHROPIC_AUTH_TOKEN` takes precedence over every profile, and it does so silently. A block that sets `profile` is the one exception:

```hcl
provider "anthropic" {
  organization_id = var.organization_id
  profile         = "default"
}
```